**Checking 30 services without carrying 30 results in Claude's context**

*My agent makes one tool call per service to get failure rates for 30 services. I only care about the worst three. Won't Claude drop the other 27 results on its own?*

It won't. Ordinarily your agent adds each result to the next request like any other tool result, so all 30 stay in every request from then on. Programmatic tool calling avoids that by having Claude write code that calls your tools. In this case Claude writes a few lines that make the 30 calls, sort the results and keep the top 3. Those 3 results are all that Claude reads. This works because the rule, keeping the three that fail most, can be stated before any result is seen.